**Routes: syntax, minimum and maximum**

Routes in a Claude Enterprise MCP tunnel are one-line entries that pair a name with a server's internal URL:

```yaml
docs: http://docs-mcp.example.corp:8080
```

The name, `docs` in this entry, is built from lowercase letters, digits, and hyphens. A tunnel stack must have at least one route. The upper bound is 100. Going beyond it affects more than the extra entry, because the tunnel client then can't connect and all of its routes stop working.